Ireland's Higher Education Authority, acting through the National Forum for the Enhancement of Teaching and Learning, gave partial support to an open online course about AI collaboration on Claude Academy. Three parties hold its 2025 copyright: Anthropic, Joseph Feller, and Rick Dakan. The license it carries is CC BY-NC-SA 4.0, and the course's title is "AI Fluency: Framework and foundations."